# Code review: a cleanup script for a Managed Agents agent (Python)

The pull request says it "removes delegation, then temporarily parks the agent." It targets Claude Managed Agents, which is in beta under the `managed-agents-2026-04-01` header.

```python
cleared_agent = client.beta.agents.update(
    agent.id,
    description=None,
    metadata={"team": None},
    multiagent={"type": "multiagent_20261001", "workflows": None},
)

archived = client.beta.agents.archive(agent.id)
```

**Comment 1: the update does not remove delegation.** The `multiagent` block governs handing work to other agents. As written, the call blanks the description, deletes the `team` key from metadata, and enables dynamic workflows. To drop the entire block, pass `multiagent=None`, which corresponds to `"multiagent": null` in JSON.

**Comment 2: use the right null in ports of this script.** TypeScript takes `multiagent: null`, Ruby `multiagent: nil`, Java `.multiagent(Optional.empty())`, C# `Multiagent = null`, and Rust `.multiagent(Nullable::Null)`. In Go, write `Multiagent: param.NullStruct[anthropic.BetaManagedAgentsMultiagentParamsUnion]()`. In PHP, pass `requestOptions: ['extraBodyParams' => ['multiagent' => null]]`.

**Comment 3: archiving is permanent.** "Temporarily" is wrong here. An archived agent is read-only, and the step can't be undone. It also doesn't halt running work: existing sessions keep going, and only new sessions are barred from referencing the agent. If the team expects to start sessions from this agent again, delete the archive call.

**Comment 4: log the timestamp if the archive stays.** The response to `client.beta.agents.archive` fills in `archived_at` with the moment of archiving, so `archived.archived_at.isoformat()` gives a printable value. The Java and PHP SDKs name the field `archivedAt`, and the C# and Go SDKs name it `ArchivedAt`.